For its trivia-night product, a pub-entertainment startup turns the randomness up when drafting questions and down when checking answers. It plans to move from Claude Sonnet 4.6 to Claude Sonnet 5.6, or to Claude Haiku 5.5, and wants to know whether both dials carry over.

They do not. Claude Sonnet 5.6, Claude Sonnet 5.5, Claude Sonnet 5 and Claude Haiku 5.5 reject non-default values of the sampling parameters `temperature`, `top_p` and `top_k`. A raised value and a lowered value both fail. This differs slightly from Claude Opus 4.7 and later, which return a 400 even when the default value is sent.

The startup should delete the settings when it changes models. In the `anthropic` Python SDK 1.x, sending them through `extra_body` does not change what these models accept. On API version `2026-10-21`, the Claude API rejects all three parameters on every model.